A transplant program's data manager notices that her extracts list a donor's infection as if the recipient had it, and a colleague in obstetrics reports the same mix-up with findings about a fetus.

The clinical-note-extract skill in Anthropic's anthropics/healthcare repository handles this with its `experiencer` axis, which records whom a clinical finding is asserted of. It has three values. `patient` is the default. A finding asserted of a relative is `family_member`, as in "Mother with breast cancer." A finding asserted of a donor, a fetus or another non-patient is `other`. The donor's infection and the fetal finding would therefore both be coded `other`. The axis is independent of the skill's `presence` and `temporality` axes, so a non-patient finding can still be marked as denied, uncertain or past on those axes.